Part of the merchant agent's prompt in anthropics/commerce-agents is cached, while another part is made for each request and fenced. The `merchant_agent` package, which holds what the agent's three paths (Messages API, Claude Agent SDK, Managed Agents) agree on, gives each part its own builder. Per-request, fenced context comes from `build_dynamic_context`, and the cached portion comes from `build_static_system`. Both functions are found in the module `prompt.py`.